Normalization is applied to both URLs that Claude Managed Agents (beta) compares when it looks for a vault credential: the credential's `mcp_server_url` and the `url` that the agent declares for its Model Context Protocol (MCP) server. It lowercases the scheme and the host, drops a default port, and strips trailing slashes. As a result, a match survives differences in host casing, a default port written out explicitly, or a trailing slash. A different path, subdomain or non-default port still prevents the match.